**Q: Reviewing a PR that sends system-role messages partway through a conversation, and I see no beta header anywhere. Did the author forget it?**

Nothing was forgotten. In the Claude API, appending `{"role": "system", "content": "..."}` to `messages[]` requires no beta header, provided the model and the platform support the feature.

Check the model selection in that PR instead. Claude Sonnet 5 does not support mid-conversation system messages, and operator instructions for it go through the top-level `system` field. Claude Sonnet 5.5 and Claude Sonnet 5.6 do support them, so the close version numbers are easy to confuse. If the code can run against several models or platforms, it should choose the path from the model ID and the platform rather than by catching an error.